A seat tier with a seat limit needs care on the Group mappings page in Claude for Government, because mapping a directory group to it can move other people off it. The move happens at a reconciliation, the pass that applies directory data and mappings to the user list. Provisioned users who are on that tier and belong to no mapped group can be moved to another tier. The exception is the tier marked **New members start here**, where those users stay.